Part 1 of Anthropic's Ship Your First Managed Agent workshop builds a single agent on Claude Managed Agents. Given the prompt "get the agent online", Claude Code fills in eight functions: an environment, the uploaded log, a skill, the agent, a session, the event stream loop, the custom tool handlers and session delete. Once the check passes, the participant reloads the dashboard, clicks + for a new session and asks, "What caused the checkout latency spike?"